A community theater's volunteer webmaster finds that the custom rehearsal video room works for some cast members but not for those who browse with an ad blocker. The page pulls Zoom's library straight from Zoom's servers.

The `build-zoom-video-sdk-app` skill, from the Zoom plugin in Anthropic's knowledge-work-plugins repository, warns that ad blockers block `source.zoom.us` and recommends self-hosting the Zoom Video SDK to avoid issues. She downloads the file locally:

```bash
curl "https://source.zoom.us/videosdk/zoom-video-1.12.0.min.js" -o js/zoom-video-sdk.min.js
```

Then she loads her own copy:

```html
<script src="js/zoom-video-sdk.min.js"></script>
```

The SDK file now comes from the theater's site instead of the blocked domain. This build exports as `WebVideoSDK`, so her code gets the SDK with `WebVideoSDK.default`.